**I want to kill one Claude OAuth access token but keep the refresh token. Does `token_type_hint` narrow the revocation?**

No. Claude Platform OAuth (beta) accepts `token_type_hint` and ignores it. Passing an access or refresh token as `token` ends the connection that it belongs to, plus all of that connection's tokens. The exception is an access token approved under the deprecated `org:billing_attribution` scope, which ends alone.

A `POST` to `https://auth.claude.com/v1/oauth/revoke` carries client authentication and exactly one target: `token`, `connection_id` (an `ocon_` ID, one connection), or `user_profile_id` (a `uprof_` ID, all of your app's connections on that profile).

```json
{
  "client_id": "<client ID>",
  "client_assertion_type": "urn:ietf:params:oauth:client-assertion-type:jwt-bearer",
  "client_assertion": "<JWT from your identity provider>",
  "connection_id": "ocon_01HV9Z"
}
```